**Malformed request or unavailable option: choosing the MCP events error**

A client asks for push delivery on an event type that does not offer it. The request is well-formed, so a server following SEP-3415 (the MCP Events extension proposal, created 2026-10-05) answers `-32026`, named `Unsupported`, and identifies the option in `data`, such as `{ "feature": "deliveryMode", "value": "push" }`. Compare a request whose arguments fail the event's `inputSchema`, whose `delivery.url` is malformed or lacks `https`, or whose `delivery.secret` is not a valid `whsec_` value. Those requests are statically invalid and get the standard JSON-RPC code `-32602`, `InvalidParams`.